**I run a small nonprofit, and honestly we'd love to use AI more but have nobody with the time to figure it out. Is my situation the kind of thing Claude Corps is meant for?**

Yes, that is the gap Anthropic describes. Its stated reasoning is that many nonprofits want to do more with AI, but not all have the resources or support to realize its benefits on their own. Claude Corps, Anthropic's 12-month fellowship that embeds AI-trained, early-career fellows in nonprofits, has a two-part goal. The first part is to amplify the work that nonprofits are already doing. The second is to equip the next generation of talent to put AI to work for the greater good. Organizations apply to become hosts.